**Q: My Claude Managed Agents workflow has two reviewers rate each draft headline separately, and reviewer B quoted reviewer A's notes. How did it even see them?**

It could read them from disk. Each thread in Managed Agents (beta) has its own conversation history, but all threads of a dynamic workflow run share the session's container and files. Notes that reviewer A saves are files that reviewer B can open.

Independence between judging agents therefore rests on their prompts, which have to keep them away from one another's files. Read the workflow and check whether the reviewers' prompts say so. If they don't, put the rule in the agent's system prompt along with "state this to every agent word for word", then search the next run's workflow for the rule's words.